**Q: The deck from Anthropic's pitch-deck skill already went through validation. I gather I should still open it in PowerPoint before sending it out?**

Yes. The last item in the skill's Final Quality Checklist tells Claude to recommend that the user validate the deck in Microsoft PowerPoint before distribution. The pitch-deck skill, in the Pitch Agent plugin of the anthropics/financial-services repository, uses LibreOffice for validation, and LibreOffice may render the file differently. According to the skill, that validation catches structural issues such as missing content and broken tables, but cannot catch font substitution, subtle alignment shifts or gradient problems. Deliveries must always include this statement: "This file was validated using LibreOffice. Please review in Microsoft PowerPoint before distribution, as rendering differences may exist."